One call runs once per end customer and another runs on every request: that is how attribution to end customers is split in the Claude API SDKs. The one-time step registers the customer and yields a user profile with an `id`, which you save because repeating the step isn't idempotent. The recurring step is an ordinary message request that carries the saved `id`, and requests without one aren't attributed to any customer. In Python the first step is `client.user_profiles.create(...)`, in TypeScript it is `client.userProfiles.create`, and the second step in Python is `client.messages.create(..., user_profile_id=profile.id)`.